The office manager of a chain of auto repair shops would like the booking system to text customers when a car is ready and to collect the parts orders that suppliers still fax in. The shops run as Zoom sub accounts, and her developer asks whether texting and faxing fall under one permission.

Both appear under Zoom's classic OAuth scope `phone:master`, which views and manages all sub accounts' Zoom Phone information. The Zoom plugin in Anthropic's knowledge-work-plugins repository lists the APIs in `classic-scopes.md`. On the SMS side are Post SMS message, Get SMS by message ID, Get account's SMS sessions, List SMS campaigns and Assign a phone number to SMS campaign. On the fax side are Download fax file, Get account's fax logs and Get extension's fax logs, so the developer can look at fax activity for a whole account or a single extension.